Fifteen principles, split evenly into three groups, sum up how a Claude Code slash command should be prepared for marketplace distribution. Five fall under Distribution Design, five under Marketplace Success and five under Quality Standards. This list is the closing best practices summary of `marketplace-considerations.md`, one of the reference files of the plugin-dev plugin's command-development skill in the anthropics/claude-plugins-official repository on GitHub.